**Q: I'm building a feature where users record a browser task and Claude replays it. Storing a CSS selector per step should be enough, so pixel coordinates are redundant, right?**

They aren't redundant. The demonstration-recording pattern in Anthropic's May 13, 2026 article "Best practices for computer and browser use with Claude" captures both on purpose. Anthropic uses this pattern in Claude in Chrome, where it is called "Teach Mode". Selectors hold up better when a layout changes, and coordinates give Claude a visual fallback when a selector breaks. Each step also stores viewport dimensions, so coordinates can be scaled when the playback environment differs from the recording one. The advice covers the Claude 4.6 family and Opus 4.7. These are the relevant `WorkflowStep` fields:

```python
selector: Optional[str] = None           # CSS selector or XPath
coordinates: Optional[dict] = None       # {"x": int, "y": int}
viewport_dimensions: Optional[dict] = None  # {"width": int, "height": int}
```